The pre-installed Playwright packages are the ones to use for browser automation in a Claude Managed Agents (beta) cloud sandbox. They work with the Chromium browser that the sandbox already contains. A different Playwright version, installed by the agent, would look for a browser build that is not present. Chromium is the browser provided for Playwright; Firefox and WebKit are not installed.